When Claude Tag ends up with a credential issued by AWS, Google Cloud, or a company's authorization server, it obtained that credential through a token exchange, presenting its signed identity token (a JWT naming the organization and agent) in return. Where the receiving system instead reads the JWT from the `Authorization: Bearer` header and checks it on the spot, that system is a gateway run by the organization. Federated agent access supports both delivery paths.